Why would a caller on Claude Models on Google Cloud (Anthropic managed) read a session's events without trouble and then receive HTTP 403 when sending one? Holding only `roles/claude.viewer` produces that pattern. `GET /v1/sessions/{session_id}/events` succeeds because it checks `sessions.get`, which each of the three predefined IAM roles contains. `POST /v1/sessions/{session_id}/events` fails because it checks `sessions.update`, and the only predefined roles with that permission are `roles/claude.user` and `roles/claude.admin`.